**Q: I'm new to trade studies. What does Claude actually need in front of it to run one with the trade-study-report skill?**

The trade-study-report skill in Anthropic's Claude for Manufacturing plugin is built around a matrix with four parts. Criteria are what matters to the decision, such as cost, mass, manufacturability, lead time, stiffness, thermal performance and serviceability. Weights say how much each criterion matters and are usually percentages summing to 100. Options are the candidate designs, which are often the variants produced by the `design-space-explore` skill. Scores are the ratings of each option against each criterion. The weighted totals and the ranking are computed from the weights and scores, so the skill has Claude validate the matrix before computing anything.